Raw XML access is the docx skill's term for unpacking a .docx file and reading the XML inside it. The docx skill, a Claude skill for Word documents reproduced in Anthropic's guide "How to create Skills," says this access is needed for comments, complex formatting, document structure, embedded media and metadata. Unpacking is done with a Python script that takes the file and a destination directory:

```bash
python ooxml/scripts/unpack.py <office_file> <output_directory>
```